Trading data analysis, risk modeling, and regulatory compliance are the three areas for which Anthropic presents what it calls proven workflows in a webinar about Claude Code. Together they make up the financial services best practices taught in the on-demand session "Claude Code in Financial Services: From Analyzing Data to Modernizing Legacy Systems."